Editing a pull request's title or description can produce a brief security scan run, and that is harmless provided its summary links a review: the earlier verdict is simply being repeated. Equally harmless is the message `The session changed files that later steps trust, so they were restored: .git/config`, since every scan displays it. Anthropic's troubleshooting table for the Claude Security GitHub Action lists both as needing no fix.